A senior designer is skeptical about letting an assistant drive her STAAD.Pro models. She has two questions: will it be sluggish, and will it reach only a handful of the program's functions?

Bentley Systems addresses both in its Claude marketplace listing for the OpenSTAAD MCP Server, a connector that lets Claude interact with STAAD.Pro models. Under the heading "Fast and flexible," Bentley says the server offers minimal latency, meaning little delay, and can interact with every STAAD.Pro feature covered by the OpenSTAAD API.

That last phrase sets the scope. The server works through the OpenSTAAD API, the programming interface to STAAD.Pro, so Bentley's claim extends to the features that API covers. To judge whether a given feature falls within the claim, she checks whether the OpenSTAAD API covers it.